Tomás helps organize open-source contributors and has drafted a proposal for the Model Context Protocol (MCP) community. Filling in the header of his file, he types "Feature request" as the category, then wonders whether free text is allowed there.

The category comes from a fixed list. SEP-1850, the MCP process proposal created 2025-11-20 that sets the format for SEPs (MCP's proposal files), gives the `Type` field three possible values: Standards Track, Informational or Process.

```markdown
- **Type**: Standards Track | Informational | Process
```

Tomás picks exactly one and deletes the others. SEP-1850 offers a worked case: it defines the pull request workflow for proposals, and its own type is Process. That document has reached Final status and stands as a historical record of the accepted design, so anything changed afterward isn't shown in it.